**We built a one-button landing page for Claude connector sign-ups. People picked our connector themselves, so can we leave the product name off?**

Keep the name on it. Not everyone arrives from your own listing: a person might come from a plugin, which is a bundle of connectors and tools, that someone else published. Naming your product tells them whose site they are on.

The page itself is optional in sign-up with Claude (a beta feature). When Claude's request has `idp_hint=claude`, you could redirect straight to Claude's approval page. The Continue with Claude page exists for developers who want people to see their site first, and it holds one button labeled with any of the allowed phrases.